**The tools of the mgdb plugin, grouped by name**

The mgdb (metagenomic database) plugin for Claude lists 22 tools. The groups below follow the words that the tool names share.

| Name pattern | Tools |
|---|---|
| `protein_` | `protein_hash`, `protein_get`, `protein_pfam`, `protein_dnds`, `protein_loci` |
| `contig_` | `contig_get`, `contig_samples` |
| `sample_` | `sample_get` |
| `gtdbvr_` | `gtdbvr_get`, `gtdbvr_by_genome` |
| `seq_search` | `seq_search`, `seq_search_status` |
| `expand_` | `expand_clusters`, `expand_uniref50` |
| `search_` | `search_fast` |
| `foldseek_` | `foldseek_search`, `foldseek_search_afdb`, `foldseek_search_esmatlas`, `foldseek_search_all`, `foldseek_to_3di`, `foldseek_afdb_status` |
| `afdb_` | `afdb_structure` |

Seven of the 22 carry Foldseek or AFDB in their names: the six that begin with `foldseek_`, plus `afdb_structure`. The other fifteen fill the first seven rows of the table. The largest single group is `foldseek_` with six tools, followed by `protein_` with five.

Taken together, the plugin supports three kinds of work. The first is finding a protein, either by entering its sequence or by matching it against close known relatives. The second is examining that protein's context: which family it is in, what Pfam domains it has, which genes sit beside it, what DNA lies nearby and which samples it came from. The third is reaching beyond close matches to distant relatives, which mgdb can search for on the basis of sequence or on the basis of structure.